An engineer building a code-audit service has written a script that farms chunks of a huge repository out to helper models and collects their answers. Claude Managed Agents offers multiagent orchestration for this, where a lead model, the orchestrator, calls subagents.

Anthropic used it, with the `multiagent_20261001` type, in its internal defect-search benchmark on a Python corpus split into 201 parts. The orchestrator (Claude Opus 5.5, Claude Fable 5.1 or Claude Fable 5.2) ran at `high` effort. It called one predefined agent as the subagent, left at its model's default effort: Claude Sonnet 5.5 at `high` or Claude Haiku 5.5 at `medium`. The subagent was called once per part, up to 25 at a time. Inline agents and dynamic workflows were turned off. An engineer who wants a setup comparable to Anthropic's orchestrator results should match these settings.